**Q: A teammate wrote a helper that scrubs thinking blocks from conversations before we resend refused Claude batch requests to our backup model. He says that's all the conversion required. Right?**

He has it backwards. Thinking blocks can stay in the message history when a request refused in a Claude Message Batch goes to a second model, so the scrubbing helper isn't required.

The part that needs attention is the request's settings. They were chosen for the first model, and they must fit the second one, so check them and adjust whatever doesn't suit the backup model before resubmitting. Anthropic's "Settings to change in your own retry" guidance lists the fields to check. His effort is better spent on a helper that reviews those settings and passes the history through as it is.